**Reading the stop reason and usage while streaming**

During a streamed Claude Messages API call, an application often needs to learn why the response stopped and how many tokens it used. One event type delivers both. Its `delta` object holds `stop_reason`, `stop_sequence` (the custom stop sequence generated, if any), `stop_details` and `container`, all nullable. Token usage for billing and rate limits comes in its `usage` field, typed `MessageDeltaUsage`. The event to listen for is `message_delta`.